`files.store.directory.path` (`CMA_FILES__STORE__DIRECTORY__PATH`) names the directory where a self-hosted Claude Managed Agents server keeps Files API contents. It applies only with `files.store.backend: directory`, has no default, and must be the path of a directory that already exists. The `directory` backend is for servers on one host, and unlike the `azure`, `gcs`, and `s3` backends, it doesn't need `store.backend: postgres`.